**Claude Code settings that seem ignored in Claude Desktop**

In a local session of Claude Desktop's Code tab, a question from Claude waits until the user answers, plan approval offers no option to clear context, and one more setting does nothing at all. The reason is that the Code tab takes the place of the terminal interface, so some keys work differently there or show no result. Removing them is unnecessary, since terminal sessions continue to honor them. The keys behind these three cases are `askUserQuestionTimeout`, `showClearContextOnPlanAccept` and `awaySummaryEnabled`, and other keys are affected too.